`COMPOSE_FILE=docker-compose.yml:docker-compose.egress.yml` is the `.env` entry that makes the Docker Compose stack of self-hosted Claude Managed Agents load its egress gateway, the `cma-egress` proxy for sandbox internet traffic. Work from the directory that contains `docker-compose.yml`:

```bash
echo 'COMPOSE_FILE=docker-compose.yml:docker-compose.egress.yml' >> .env
docker compose up --build -d
```

Append any additional Compose file that you use to the same line. Unset `COMPOSE_FILE` in your shell if it is defined there, because the shell's value overrides the one in `.env`.